**`pause_after_compaction`**

`pause_after_compaction` is a setting for the Claude API's server-side compaction (beta), the feature that automatically summarizes a conversation when input tokens exceed a trigger threshold. Setting it lets a developer attach the most recent messages, including screenshots, across compaction events. Anthropic mentions the setting in its May 13, 2026 article "Best practices for computer and browser use with Claude", as part of its advice on managing context for long-running agents.